**Our login callback is hosted by an authentication vendor, and I can't touch their DNS. Does that block us from publishing a Sign in with Claude app?**

It doesn't. To publish a Sign in with Claude OAuth app (beta), the only domain you prove is the one your homepage is on. The redirect URI, which is the address the browser returns to after sign-in, can sit on another domain, such as your authentication vendor's. Timing matters here: register the vendor's URI before you publish. Once the app is live, a new redirect URI that isn't local must be on a proven domain, while URIs that are already registered need no proof.